A bundle plugin in Claude Code is a plugin whose manifest contains a `name` and a `dependencies` array, so that one `claude plugin install` brings in a curated set of plugins. It is a valid plugin because a manifest needs only `name`. A platform team might publish this role-specific bundle in an internal marketplace, as `.claude-plugin/plugin.json`:

```json
{
  "name": "backend-standard",
  "version": "1.0.0",
  "description": "Standard plugin set for backend engineers",
  "dependencies": [
    "secrets-vault",
    "deploy-kit",
    { "name": "db-migrate", "version": "^3.0" },
    "oncall-runbook"
  ]
}
```